Two founders run a language-tutoring chat app on a standard Claude API account. The card they signed up with is about to expire, and one of them is drafting an email asking where to enter a new one and how to top up before a launch.

Both tasks happen in one place, the Billing page of the Claude Console at `platform.claude.com/spending/billing`. That page is where account holders manage payment methods and where they buy credits, with a minimum purchase of $5 USD. Standard accounts can pay with major credit cards, so a replacement card of that kind is what the founders need. All Claude API payments are in USD. Invoicing and other payment methods are something enterprise customers can arrange, while a standard account like theirs uses a card through the Billing page.